Anyone verifying an Anthropic webhook signature by hand needs the header names that really arrive with the request. The setup guide for the Linear × Claude Managed Agents bridge (`managed-agents/linear/skill.md` in `anthropics/claude-quickstarts`) reports a mismatch here: the docs say `X-Webhook-Signature`, while the delivered request uses the Standard Webhooks spec names `Webhook-Signature`, `Webhook-Id` and `Webhook-Timestamp`. Code that leaves verification to the SDK is unaffected, because the mismatch is already handled by `webhooks.unwrap()`.